# Review Notes on a Claude Science Onboarding Draft

A research group drafted this paragraph for new members:

> "The Claude desktop app has closed, so don't use it for Claude Science. To confirm that you have the new version, check that the screen says 'Claude Science.' Any Claude Science documentation will apply to you."

**Sentence 1 names the wrong app.** The product that closed is the Claude Science desktop app, a standalone program. The Claude desktop app is something else: it is the app for using Claude on your computer. A member who opens Claude Science in a chat inside the Claude desktop app is using the current Claude Science, so the draft warns people away from a valid way to reach it.

**Sentence 2 proposes a test that can't work.** The old app and the current product show the same name on screen. The dependable checks are how a person got Claude Science and where that person opens it.

**Sentence 3 overlooks a split.** Two sets of documentation exist, one for the closed desktop app and one for Claude Science in Claude. New members need the second.

**Suggested rewrite:**

> "Claude Science has moved into Claude, and the standalone Claude Science desktop app has closed. Turn Claude Science on in Claude and use it in a chat, including a chat in the Claude desktop app. The old and current versions share an on-screen name, so tell them apart by how you got yours and where you open it, then read the documentation for the current version."